**Q: I went through the Claude Code Migration Kit's `settings.json` and found nothing protecting RULEBOOK.md. What stops an agent from rewriting the rulebook mid-batch?**

The omission is deliberate. The Claude Code Migration Kit has no deny rule for editing the rulebook because permission rules can't express "read-only for loop agents, writable for the human." Two other mechanisms enforce the restriction. The first is prompt contract: every kit prompt queues amendments to the rulebook instead of applying them. The second is review: any diff that touches RULEBOOK.md inside a batch counts as an automatic finding. The human keeps the ability to edit the file.